**Q: I added penalties to my Claude API agent eval for every failed step, plus some partial credit. Now the variant that barely attempts anything ranks first. What did I break?**

Your scoring has made a degenerate policy optimal. A degenerate policy is one that scores well on the metric without doing the task, and "do nothing" is the plain example. When the penalties for trying and stumbling outweigh the reward for succeeding, doing nothing wins.

Compare the score for a run that takes no action with the score for a run that makes some mistakes and then solves the task. If the idle run comes out ahead, rebalance the penalties and partial credit until success is worth attempting. Any grader that uses partial credit or penalties needs this check.